**Plan review: a draft rollout of Enterprise Frontier Safeguards**

An engineer drafted a plan to request Enterprise Frontier Safeguards (EFS, in beta) on Claude Platform on AWS. The reviewer's comments follow each quoted line.

> "Any company holding a BAA is disqualified, so check that first."

This is too broad. On Claude Platform on AWS, a Business Associate Agreement (BAA) with Anthropic doesn't by itself block EFS. The real blocker is HIPAA readiness: an organization that has it turned on can't get EFS.

> "After we click Accept terms, we have access."

One condition is missing. Access begins only when the terms are accepted and Anthropic also holds a record that the organization doesn't process protected health information (PHI). Add that the record rules out HIPAA readiness for that organization. If the Verification Portal asks about PHI, follow its prompts. If it never asks, have the Anthropic account team add the record.

> "We always give the PHI confirmation for the organization we use today."

Add an exception. A company with both a BAA and Legacy Zero Data Retention (ZDR) should use EFS in a new organization, and it shouldn't confirm that its current organization is free of PHI, whether in the portal or through the account team.

> "Our customer-facing product can share the EFS setup."

Remove this for now. EFS is limited to the organization's internal use unless Anthropic approves the company to offer it to customers.

> "Other Anthropic programs are unaffected."

That isn't established. Some Anthropic access programs can't be combined with EFS, so list the programs that each organization uses and send the list to the account team or Anthropic support. The Cyber Verification Program is one that does combine with EFS.